The `rubric` field of a `user.define_outcome` event in Claude Managed Agents (beta) carries the criteria that the grader uses to score the agent's work. It accepts two shapes, shown here in Python: inline text, or a reference to a file uploaded through the Files API. `RUBRIC` is a markdown string and `rubric` is the upload result.

```python
inline_rubric = {"type": "text", "content": RUBRIC}
file_rubric = {"type": "file", "file_id": rubric.id}
```